**`action`: required, two values, always under HTTP 200**

`action` states the outcome of an Inference hooks verdict and must be `"allow"` or `"deny"`. The AI security server (the HTTPS service that a Claude Enterprise organization runs to judge governed requests) sends it in a JSON body with status 200 for either outcome:

```json
{
  "action": "deny"
}
```

A non-200 status, a body that can't be parsed, or a different `action` value is a webhook failure. No deny results from it; the organization's failure handling setting applies in place of a verdict.